A warehouse operations manager hesitates before adding an AI assistant to his company's chat. The leadership team has private channels he is not part of, and he wonders whether asking the assistant a question could pull in discussions from those rooms. Anthropic addressed this when it introduced Claude in Slack, its app for Slack workspaces, on October 1, 2025. Claude in Slack searches only the public and private Slack channels that the user has access to. It accesses only the channels and conversations that the user has permission to view, and it respects all existing Slack permissions. When the manager asks Claude about a shipping delay, the search covers the public and private channels he can see. The private leadership channels outside his permissions are not searched.